A tenant tells a housing clinic student about two dates: one for responding to the eviction complaint and one for appearing in court. The student expects a single tidy entry covering both and is surprised to find two separate things to copy.

That is by design in the `/legal-clinic:client-intake` skill, part of Anthropic's claude-for-legal legal-clinic plugin. The skill has Claude produce copyable `/legal-clinic:deadlines --add` blocks for logging deadlines, and its rule reads: "One block per deadline surfaced. Do not combine." The reason is that each block routes through the deadlines skill's pre-add duplicate check, the check for an existing entry that runs before a new one is added.

So the tenant's summary carries two blocks under Deadlines to log, one with `type=response` and one with `type=hearing`. The student copies each one separately.